The brand lead at a museum has two jobs this week: correct one shade of green that is slightly off, and add a second theme for an exhibition. Both concern the museum's design system in Claude, the page that records its colors, type and components (in beta on Pro, Max, Ultra, Team and Enterprise plans).

The green is a small change, so she makes it directly on the design system's page. The overview text, token values (such as a color's value), notes, fonts and assets can all be edited there. Values, overview text and notes save as she goes.

The theme is a larger change. For that she asks Claude in the conversation beside the page. The same route applies to changing a component's code: page editing doesn't cover it, so she describes the change to Claude.